**Q: Code grader vs. model grader: which one checks what?**

In the evaluation of generated code from the Claude Academy course "Claude with Google Cloud's Vertex AI", the work splits two to one. The code grader, which is Python code that examines the output, handles Format (only the requested Python, JSON or Regex, with no explanations) and Valid Syntax (the output parses correctly as the intended language). The model grader, where an AI model scores the response, handles Task Following, meaning whether the response directly addresses what was asked and is accurate. You run both rather than choosing between them, because together the two graders provide a comprehensive evaluation.